**Q: I've done plenty of C++, just never with Zoom. How are the Video SDK headers for Linux organized, and which ones deal with virtual audio and injecting video?**

The project layout in the Zoom plugin's `video-sdk/linux` skill, from Anthropic's knowledge-work-plugins repository, puts the SDK headers in `include/zoom_video_sdk/`. Its top level shows `zoom_video_sdk_api.h`, `zoom_video_sdk_interface.h`, `zoom_video_sdk_delegate_interface.h` and `zoom_video_sdk_def.h`. Below that, a `helpers/` folder holds feature-specific interfaces. Virtual audio is in `zoom_video_sdk_audio_send_rawdata_interface.h`, and video injection is in `zoom_video_sdk_video_source_helper_interface.h`. The same folder also has the audio, video and user helper headers, such as `zoom_video_sdk_audio_helper_interface.h`.